The support team at a furniture retailer wants to ask Claude about orders from their Slack channel. Their administrator wonders whether each agent needs a Claude account first, and who else in the channel could use the order system's access.

Claude Tag handles this with a bundle, a named set of access such as connectors and allowed domains. When the bundle applies to Slack, a workspace, or a channel, it reaches Claude Tag sessions in that place. The administrator sets this with the bundle's **Where it applies** switches in **Organization settings > Claude Tag** on claude.ai.

By default, Slack users there can ask Claude to use the bundle without having a Claude account. The agents can therefore start without accounts, and so can other Slack users in that channel. If that is too broad, the administrator can restrict who can use Claude in Slack.